**How to build and test a Claude Desktop configuration before an MDM rollout**

These steps produce a configuration that you can later push with a mobile device management (MDM) tool.

1. Install Claude Desktop on an admin workstation and launch it.
2. Stay on the login screen. Do not sign in, and do not create an Anthropic account.
3. Find the menus. On macOS, use the menu bar. On Windows and Linux, open the application menu ☰ in the top-left of the login screen.
4. Choose **Help → Troubleshooting → Enable Developer Mode**.
5. Choose **Developer → Configure Third-Party Inference…**. The in-app configuration window opens.
6. Go through the sections in the left sidebar in order. Every section covers one group of configuration keys, and the window checks each value as you enter it.
7. Click **Apply Changes** to try the result. This button writes the configuration into your own Claude settings and relaunches the app on your machine.
8. When the configuration works, click **Export** and pick a format.

The last two buttons serve different purposes. **Apply Changes** alters the workstation in front of you, so it is the tool for testing. **Export** creates the file for fleet deployment and changes nothing in your local settings.

Use **Export** whenever a configuration has to reach another device, even a single colleague's laptop. The app keeps its own saved configuration files, and those should not be copied to another device or to another user account.